Sessions in Claude Managed Agents (beta) have an upper bound of 500 skills each, where a skill is a reusable, filesystem-based resource that gives an agent domain expertise. The limit is measured across the whole session. If several agents share it, as in multiagent orchestration, their skills are merged into a single deduplicated set, and the size of that set is what must stay at or below 500.